# Troubleshooting: setup passed, but the MCP tunnel has loose ends

**Applies to:** Claude Enterprise MCP tunnels after setup was rerun with a new setup token (research preview tunnels from release 3.0.0).

**The original task is half done.** Finish whichever install or procedure setup interrupted before anything else.

**You aren't sure when to check certificate authorities (CAs).** Check the tunnel's CAs now, with one exception: if setup added a CA, or the procedure that led you here continues by serving a new certificate, wait until that certificate is served. Also check whether to switch to a CA that setup added, unless setup interrupted a CA replacement.

**The earlier failure came from the wrong credential.** An API key or token stored by mistake is still valid. For a connect token that an install uses, replace it instead of revoking it. For anything else, find its other uses first, because revoking ends them, and then have it revoked. A setup token issued for a different tunnel appears on that tunnel's page.

**Certificates lists a CA you want gone.** Among other conditions, an Owner revokes a CA only when it is a non-revoked entry under **Certificates** missing from your list of CAs in use. If every entry is on the list, revoke nothing. A wrong revocation makes requests fail immediately on any install still using the CA, until an Owner adds it again or you replace it.

**Nobody recognizes an entry.** Follow the response to a compromised tunnel too, even when the Owner has already revoked that CA. A single entry for a CA that an install lost is accounted for, unless its key could be exposed.